**Omega Point and its connector for Claude**

Omega Point is listed on the Claude marketplace, where the company calls itself the AI-native investment intelligence platform for hedge funds, asset managers and allocators. Its listing sums up the product in one line: "Turn market, index, and portfolio data into decisions: institutional risk, performance, and factor analytics in one place."

The connector is the link between Claude and that platform. Through it, Claude can reason directly over a user's portfolio by running the same risk and performance analytics that power Omega Point's institutional dashboards. Omega Point says the results are grounded in the user's live positions and today's market, and it contrasts this with relying on "the model's best guess."

According to Omega Point, the user asks a question in plain language, and Claude returns a deterministic answer that ties out to the platform. To tie out means to reconcile, so the claim is that the figures Claude reports agree with the figures in Omega Point itself.

The connector exposes five tools to Claude, listed under these names:

```
describe_tool
list_tools
list_write_tools
run_tool
run_write_tool
```

Two of the names contain the word "write" (`list_write_tools` and `run_write_tool`), and the remaining three are `describe_tool`, `list_tools` and `run_tool`.